The storage rule in Anthropic's example Python async tool loop for the Claude Messages API is that a response enters `messages` only once each of its calls has a result. It matters during a hold, when the loop leaves Claude's `wait` call unanswered until slow work finishes. An error at that point can't leave a call unanswered in the history, because the response hasn't been stored. For the same reason, a held wait call isn't in `messages` when the loop stops, and cleanup has no need to answer it.